**The Auto mode setting**

**Auto mode** is a setting on the Claude for Government Config page. By default, members cannot switch to Auto mode, which Cowork labels **Automatically approve**. Once an administrator sets **Auto mode** to **Allowed**, Claude Desktop offers the mode in Cowork and in Code sessions, and members can switch the Claude Code command-line tool to it. A bypass-permissions mode is not offered in Cowork.